Financial firms deciding where to run Anthropic's models have a choice of Azure, Google Cloud, or AWS. For purchasing, AWS Marketplace is one available channel. Anthropic lists these cloud and buying options for banks, insurers, asset and wealth managers, and fintech firms that are adopting Claude as part of Claude for Financial Services.